**Exercise: turn a plain-English spec into a Claude tool definition**

*Task.* Write the `tools` array for a Claude API request from this specification. An event must have a title, a start and an end. It may list attendee email addresses. It may repeat daily, weekly or monthly, at least once.

*Solution, in Python.*

```python
tools = [{
    "name": "create_calendar_event",
    "description": "Create a calendar event with attendees and optional recurrence.",
    "input_schema": {
        "type": "object",
        "properties": {
            "title": {"type": "string"},
            "start": {"type": "string", "format": "date-time"},
            "end": {"type": "string", "format": "date-time"},
            "attendees": {
                "type": "array",
                "items": {"type": "string", "format": "email"},
            },
            "recurrence": {
                "type": "object",
                "properties": {
                    "frequency": {"enum": ["daily", "weekly", "monthly"]},
                    "count": {"type": "integer", "minimum": 1},
                },
            },
        },
        "required": ["title", "start", "end"],
    },
}]
```

*Reading the answer.* Each definition pairs a `name` and a `description` with an `input_schema`, the JSON Schema object that tells Claude which arguments to pass. The word "must" in the specification maps to the `required` list, and the two "may" items are optional because they are left out of it. Attendees become an array, and repetition becomes a nested object in which an enum limits `frequency` and `"minimum": 1` bounds `count`.

*Using the answer.* The array is sent as `tools` in a Messages API request, together with the user's message. Given both, `claude-opus-5-6` determines from the request and the description whether to call the tool.

This is the example tool in the Claude Platform tutorial "Build a tool-using agent". That tutorial grows a calendar agent through five runnable programs, called rings, and uses this schema to show realistic input shapes in place of a single flat string.